**`invalid_client` in the deployment log on a call that should succeed. Self-hosted Claude Managed Agents, Keycloak realm. Bad key, surely?**

Not necessarily, because the clocks can be the cause. When a call that must work gets an `answer` of `invalid_client` or `invalid_grant` in the session's deployment log, compare the time on Keycloak with the time on the deployment's servers. The clocks must differ by less than 30 seconds.

An `invalid_grant` answer is the expected result while the **Custom audience mapping** value is changed on purpose for a test. The clock advice concerns calls that must work, such as the one you make after undoing a test change. If a test fails, fix that check and repeat every test.